**Which value goes in the URL for Get Federation Issuer?**

Name, issuer URL, or some ID?

**Answer:** The ID. The Claude API's beta Get Federation Issuer endpoint has one path parameter, `federation_issuer_id`, a string that identifies the federation issuer (a registered external OIDC identity provider). These IDs start with the prefix `fdis_`, as in `fdis_01SDCCSbTxrXDpWc1phhtcfK`. With that ID, the request line is:

```
GET /v1/organizations/federation_issuers/fdis_01SDCCSbTxrXDpWc1phhtcfK
```

Send it with an OAuth access token that has the `org:admin` scope. Admin API keys are not accepted on this endpoint.